**`access_type` on customer user profiles (Claude Platform Linked billing, beta)**

The `access_type` field is set when you create the user profile that a customer's Claude organization will link for Linked billing, the feature that bills Claude API requests to that organization. Omitting the field creates an `application` profile. An organization that resells Claude API access includes it with the value `passthrough`, adding this field to the request that creates the profile:

```json
"access_type": "passthrough"
```